The workspace-level accessor of the Rate Limits API, part of the Claude Admin API, exposes the endpoints for a workspace's rate limits. Each SDK nests it under the organization's workspaces, using that language's naming style. The non-Python SDKs spell it this way:

| SDK | Workspace-level accessor |
|---|---|
| TypeScript | `client.organization.workspaces.rateLimits` |
| C#, Go | `client.Organization.Workspaces.RateLimits` |
| Java | `client.organization().workspaces().rateLimits()` |
| PHP | `$client->organization->workspaces->rateLimits` |
| Rust | `client.organization().workspaces().rate_limits()` |